An IT administrator at a university is building a dashboard for the continuing education office. Staff should see a roster of Zoom webinars and be able to change the state of one. He assumes that the permissions for reading and editing a single webinar are the ones to note down.

The granular scopes reference in the Zoom plugin, from Anthropic's knowledge-work-plugins repository, lists different OAuth permission strings for these two endpoints. According to that reference, "List webinars" uses `webinar:read:list_webinars`, whereas "Get a webinar" uses `webinar:read:webinar`. "Update webinar status" uses `webinar:update:status`, whereas "Update a webinar" uses `webinar:update:webinar`.

Both of the dashboard's scopes also come in suffixed forms. The reference lists `webinar:read:list_webinars:admin` and `webinar:read:list_webinars:master` for the roster, and it lists `webinar:update:status:admin` and `webinar:update:status:master` for the status change.